# On-call runbook: four alerts from a Claude tool-using service

This runbook covers a service that calls the Claude Messages API with client tools, which the service's own code runs, and with server tools such as web search. Claude requests a client tool in a `tool_use` block, and the service answers in a `tool_result` block whose `tool_use_id` matches that block's `id`.

**Alert 1: `stop_reason` is `max_tokens` during tool use.** The response reached the request's `max_tokens` limit and was cut off. Send the request again with a larger `max_tokens` value.

**Alert 2: `stop_reason` is `pause_turn`.** The API might return this value when a request uses server tools. Make a follow-up request that includes the paused response exactly as received, without edits, and the conversation continues.

**Alert 3: a client tool threw an error.** Report the failure to Claude. Put the error message in the `content` of a `tool_result` and mark the block with `"is_error": true`:

```json
{
  "role": "user",
  "content": [
    {
      "type": "tool_result",
      "tool_use_id": "toolu_01A09q90qw90lq917835lq9",
      "content": "ConnectionError: the weather service API is not available (HTTP 500)",
      "is_error": true
    }
  ]
}
```

**Alert 4: validation rejected a tool call.** A typical case is a call that omits a required parameter. The reply has the same shape as in alert 3, but the text describes what was wrong with the call. With that information, Claude can attempt a corrected call.

| Signal | Action |
| --- | --- |
| `max_tokens` in tool use | Retry with a higher limit |
| `pause_turn` | Pass the response back as-is |
| Tool threw an error | `tool_result` with the message and `is_error` |
| Invalid call | `tool_result` stating the problem and `is_error` |